Chloe is writing the parser for a meeting-planning app and needs to know where the calendar data sits in the server's reply. In Model Context Protocol (MCP) version 2026-07-28, a `resources/read` request, which retrieves a resource's contents, gets a result like this:

```json
{
  "jsonrpc": "2.0",
  "id": 2,
  "result": {
    "resultType": "complete",
    "contents": [
      {
        "uri": "calendar://events/2027-06",
        "mimeType": "application/json",
        "text": "{\"busy\":[{\"startDate\":\"2027-06-03\",\"endDate\":\"2027-06-04\"}]}"
      }
    ],
    "ttlMs": 60000,
    "cacheScope": "private",
    "_meta": {
      "io.modelcontextprotocol/serverInfo": {
        "name": "calendar-email-server",
        "version": "1.0.0"
      }
    }
  }
}
```

The data is in the `contents` array, where this item holds `uri`, `mimeType` and `text`. `resultType` is `"complete"` here. `ttlMs` and `cacheScope` are caching hints covering freshness in milliseconds and sharing across authorization contexts. The server's name and version appear under `io.modelcontextprotocol/serverInfo` in `_meta`.